Anthropic's algorithmic-art skill sets two length limits for the algorithmic philosophy, the written aesthetic movement that Claude produces before any p5.js code. The movement gets a name of 1-2 words, and the skill's sample names are "Organic Turbulence", "Quantum Harmonics" and "Emergent Stillness". The philosophy itself is to be articulated in 4-6 paragraphs that are concise but complete. The skill is published in the anthropics/skills repository.